Goodnotes renders markdown content as formatted rich text documents, according to its Claude marketplace listing. The input is markdown, and the output is a rich text document with the formatting applied. The listing's tool set includes `create_markdown_text_document`, whose name matches this markdown-to-document function, along with two other tools.